**Does the server-side review reach my runners?**

You can find out whether auto mode's server-side classifier review gets to sessions in a Claude Code self-hosted environment, a public beta for Team and Enterprise plans, with one test session. Both runner and session need v2.1.341 or later. Give a test environment a single runner configured like your production ones. Open a session in it from claude.ai/code, pick **Auto** from the mode dropdown, and have Claude execute a file-writing shell command such as `touch /tmp/auto-mode-check`. The answer is in stdout or the `--log-file` file, on lines containing `auto mode server check`.